Luis, a startup founder, cloned a demo coding agent and ran its build commands without changing any settings. Nothing warned him, yet the commands referred to a network, a role and a repository that were not his.

LEARNINGS.md in Anthropic's archived riv2025-long-horizon-coding-agent-demo repository describes the cause. It found that the Makefile held defaults specific to the original deployment, shown here with its placeholders:

```makefile
AGENT_RUNTIME_ID ?= <ORIGINAL_RUNTIME_ID>
EXECUTION_ROLE_ARN ?= arn:aws:iam::<ORIGINAL_ACCOUNT_ID>:role/claude-code-agentcore-role
VPC_ID ?= <ORIGINAL_VPC_ID>
GITHUB_REPO ?= <ORIGINAL_OWNER>/<ORIGINAL_REPO>
```

The `?=` operator assigns a value when the variable is not already defined. A new deployer who forgot to override these four therefore got the wrong values silently. `GITHUB_REPO` matters in particular, because `make reset` uses it to close issues and delete branches. Luis needs to set all four to his own values.